**Async tools on the Claude API: what the loop may send and what it should leave alone**

An async tool is a slow tool whose call is answered right away with `status: "running"`; the real result follows later. The SDK tool runner doesn't support async tools, so the agentic loop is written by hand. That loop has an unusual exit rule. An `end_turn` stop reason normally ends the work, but while any call is still running the loop stays alive, because it still owes that call's result.

Async tools also interact with preserved thinking, which applies a prefix check to the conversation you send. The normal traffic is safe: running results pass the check, and so do late results. The risk comes from editing. Edits that can fail the check include:

- adding the wait tool entry, or changing it;
- changing a result that sits before a response containing a thinking block;
- after a compaction summary, removing or changing a call that was still running at that point;
- after a compaction summary, removing or changing that call's latest result from before it.

This list gives examples, and other edits may fail too. What a failed check leads to depends on the model, so find out the outcome for the model you deploy and do not assume one rule covers all of them.

Take a video-rendering call. The loop answers it with a running result, a response with a thinking block follows, and `end_turn` arrives while rendering continues. The loop does not exit; when the render finishes it sends the late result. Going back to rewrite the earlier running result is the kind of edit that can fail, since that result precedes a response with a thinking block.